A compile error stops a developer at a parking-permit portal: she has the incoming request's headers in an ordinary Java map and passed that map straight to the verification builder.

Verifying a Claude Managed Agents webhook (an event notification sent to her server) with the Anthropic Java SDK needs one conversion. The headers, held as a `Map<String, List<String>>`, are turned into the SDK's `com.anthropic.core.http.Headers` with `Headers.builder().putAll(requestHeaders).build()`. The result goes to `.headers(...)` on `com.anthropic.core.UnwrapWebhookParams.builder()`.

```java
import com.anthropic.core.UnwrapWebhookParams;
import com.anthropic.core.http.Headers;

// requestHeaders is a Map<String, List<String>>
var headers = Headers.builder().putAll(requestHeaders).build();
var webhookEvent = client.beta().webhooks().unwrap(UnwrapWebhookParams.builder()
    .body(rawBody)
    .headers(headers)
    .build());
```

The beta `unwrap` method then checks the signature and timestamp and parses the event, or throws `AnthropicWebhookException`. The `rawBody` beside the headers has to be the body as received, and a `fromEnv()` client reads the secret from `ANTHROPIC_WEBHOOK_SIGNING_KEY`.